The estate-and-tax-brief skill in Claude for Financial Advisors distinguishes a cross-check from a substitution. When two systems, such as the custodian and the portfolio platform, agree about an account, that counts as a cross-check. When one system merely stands in for another, it does not. Where only one system reported, the skill puts that system's name beside the value in the account's "Actual titling / beneficiary" cell and does not present the value as confirmed.